A skeptical program officer at an arts foundation has read plenty of descriptions of Claude features. What she wants is a fair comparison, with one task held constant, and some evidence that the lesson applies to more than one kind of work.

The main demonstration in Anthropic's webinar "Claude for Nonprofits: Moving Your Workflow Beyond Chat" is built that way. It takes grant writing and runs the same input four ways: through Chat, a Project, a Skill and a Connector, the last three being the steps the webinar places after chat. At each step the session pauses to name what changed, with the aim of making the difference "visible, not theoretical." After that, donor data analysis goes through the same pattern more quickly, to show that the pattern transfers. The session was presented live and can be watched on demand.